**`/v1/messages` with the `advisor` tool: data handling**

`/v1/messages` used with the `advisor` tool is the endpoint to which the advisor tool's data handling terms apply. The advisor tool is a beta Claude Platform feature that lets an executor model consult a higher-intelligence advisor model during generation. Under those terms it is eligible for zero data retention, with restrictions on Covered Models such as Claude Opus 5.6, and it is not HIPAA eligible.